A small job shop receives a drawing for a new bracket, has no Fusion connection, and still wants hours based on the part's actual features. The rfq-to-quote skill in the Claude for Manufacturing plugin has Claude offer a hand-entered feature list in place of a model. Claude prefills it as intake read the documents: from the drawing on path C2 (drawing only) or path B (drawing plus a different part's prior model), or from the text on path A (written specs only). Every feature carries its view, zone and reading basis. The estimate is marked:

```
origin: hand_entered
cad_backend: none
document_integrity: not_applicable
```

The list goes to Gate 3, the estimator's review, exactly as a model would. After the estimator confirms it, the feature path derives hours from it.